**Finding out which script changed a limit**

At Marek's fintech shop, Terraform, a CI pipeline, and a reporting job all call the Claude apps gateway admin API with one copied key. When a spend cap changed overnight, nobody could tell which tool did it.

The admin API accepts an `x-api-key` header matching a configured key. Keys in `admin.write_keys` get full access, and keys in `admin.read_keys` get `GET`-only access. Each key carries an `id` that appears in the audit log as `admin-key:<id>`.

Marek should give Terraform, CI, and each automation its own key so log entries name the caller. The reporting job only reads, so its key belongs in `admin.read_keys`. A tool that creates or updates caps with `POST` needs a write key, sent like this:

```bash
-H "x-api-key: $GATEWAY_ADMIN_WRITE_KEY"
```